A paused workflow run in Claude Managed Agents (beta) is still open, but it does not hold the session in `running`. A workflow run is one execution of a program that the agent wrote to run many agents. Because of this, the session can go idle while the run has yet to finish. Reaching the budget is one example: the session goes idle with the stop reason `budget_reached`. The work is not done until the run ends.